**Delete Service Account Workspace Member on an explicit default-workspace row**

Delete Service Account Workspace Member, a Claude API endpoint, handles the default workspace in a special way. If the service account has an explicit membership row for the default workspace, deleting that row reverts the account to its implicit `workspace_user` membership. The service account is not removed from the default workspace by this call. A further DELETE against the implicit membership returns 200 and changes nothing.